Four characters of prefix and 15 characters from the end of the session ID add up to 19, and that is why sandboxes in the claude-quickstarts `openshell/` demo are named `shs-` followed by a truncated ID. The script `on-work.sh` keeps the full session ID in the `session` label instead. Using a longer prefix means trimming more of the ID; otherwise `sandbox create` reports `name exceeds maximum length (N > 19)`. The limit is NVIDIA OpenShell's naming rule: no more than 19 characters of `[a-z0-9-]`.